**Limits are visible but the increase button is missing**

A Claude Console user on Claude Platform on AWS may see current values on the **Rate limits** page and find no way to ask for more. Viewing skips IAM action checks, while **Request higher limits** does not. Confirm that the user has the Admin role. Then confirm that the policy uses `Resource: "*"`, because a workspace ARN does not grant these account-scoped actions, which have no public API route. Seeing the button takes `ListAccountRateLimitIncreaseRequests`, and submitting takes `CreateAccountRateLimitIncreaseRequest`.